**The Compliance API switches Claude Tag recording on**

The Compliance API has to be on for an organization before the Activity Feed records its Claude Tag changes. Changes from before it was first turned on, or from a period when it is off, are not recorded. Three kinds of request to the Claude Tag API (beta, Claude Enterprise only) also leave nothing: `GET` requests, requests refused before anything is stored, and requests that change nothing. A request that changes nothing is still recorded when it sends a secret.